**Headers of Delete a Memory (Amazon Bedrock)**

`anthropic-version` and `anthropic-beta` are the two headers listed for Delete a Memory, a beta endpoint of the Claude API on Amazon Bedrock that removes a memory from a memory store. Both are optional. `anthropic-version` is a string, and `anthropic-beta` is an array of `AnthropicBeta` values. The example curl request for the endpoint sets them as follows:

```bash
-H 'anthropic-version: 2026-10-21' \
-H 'anthropic-beta: managed-agents-2026-04-01' \
```